Every 5 minutes, a cron-triggered GitHub Actions job looks for approved issues in the archived riv2025-long-horizon-coding-agent-demo; that job is `issue-poller.yml`. When it finds one, it fires a `workflow_dispatch` that starts the workflow responsible for invoking a Bedrock AgentCore session, named `agent-builder.yml`. Building the app the agent generated and deploying it to CloudFront happens whenever something is pushed to the `agent-runtime` branch, and that task belongs to `deploy-preview.yml`. The project's CLAUDE.md tabulates these three workflows with their triggers.